A team lead at an equity research shop wants her junior analysts to see exactly what steps an AI agent is asked to follow when it updates a company note after quarterly results. She needs the written procedure itself, phase by phase.

That procedure is in Anthropic's GitHub repository anthropics/financial-services. The earnings-reviewer agent plugin contains a skill called earnings-analysis, and the skill includes a reference file titled "Detailed Workflow for Earnings Updates." Its path is:

```
plugins/agent-plugins/earnings-reviewer/skills/earnings-analysis/references/workflow.md
```

The file gives step-by-step instructions for each phase of the earnings update process. It opens with a warning to always use the latest earnings data, then begins Phase 1, Earnings Data Collection. The repository's README adds that its agents draft analyst work product for review by a qualified professional and do not make investment recommendations.